Amara, a product manager who codes on the side, has just handed in her StockPilot workshop solution with frank comments about the timing of the session. She wants a link to her submission and wonders whether anyone will look at what she wrote.

The fifth and final step of the submit-solution skill in the GitHub repository anthropics/cwc-workshops covers both points. It tells Claude to give the attendee the URL of the pull request (PR) and to thank them. Claude is also to mention that facilitators read every PR and that the feedback directly shapes the next run of the workshop. Her comments sit in the "Workshop feedback" part of the PR description, which the skill treats as the workshop's feedback form, beside the summary of how she decomposed the starter agent.